Visitors need a way to reach the business behind a website, and the owner needs to receive what they write. Messages sent by visitors arrive by email and remain stored in the owner's WeInc account. A contact form is always present, while buttons for calling and for WhatsApp depend on the owner supplying numbers. These contact features come with sites built in Claude through Instant Website by WeInc.